`make demo` walks through the `openshell-policy/` demo in anthropics/claude-quickstarts. It shows example.com approved and then promoted, api.github.com rejected as `outside_ceiling`, a second session that needs no proposal, and a shrink dry run. The rejection is the demo working as intended. It happens at most twice, because the breaker stops a session at three. Every decision appears in `make status` and in `state/ledger.jsonl`. Entries with code `gateway_draft` are rules OpenShell drafts for every denied connection; they are rejected unread and do not count toward the breaker.